`/brand-review` belongs to the Marketing plugin for Claude. The command reviews content against three things supplied by the user's brand: its brand voice, its style guide and its messaging pillars. Deviations are flagged by severity, and they come with specific before/after fixes. Checking a draft before it ships is one of the uses it is intended for.